# Runbook: smoke test after replacing a worker host

Use this procedure when a self-hosted sandbox for Claude Managed Agents (beta) moves to a new Linux or macOS machine. It assumes the Claude API and the `ant` worker, the process that claims sessions from the environment's queue and runs tool calls locally.

**1. Submit the test from your own machine.** Set `ANTHROPIC_API_KEY` to your Claude API key, which must stay off the worker host, and run this Python SDK script:

```python
import anthropic

client = anthropic.Anthropic()
agent_id = "..."            # your agent's ID
environment_id = "env_..."  # the self-hosted environment

session = client.beta.sessions.create(
    agent=agent_id,
    environment_id=environment_id,
)

client.beta.sessions.events.send(
    session.id,
    events=[
        {
            "type": "user.message",
            "content": [
                {
                    "type": "text",
                    "text": 'Write the output of "uname -a" to hello.txt in your working directory.',
                },
            ],
        },
    ],
)
```

The first call creates the session, and the `user.message` event hands it the task.

**2. Don't read a successful create call as a pass.** With no worker connected, the session isn't rejected. It waits in the queue until some worker claims it.

**3. Watch the run if you need detail.** The session event stream shows the agent's work in real time.

**4. Read the file on the new host.**

```bash
cat /workspace/hello.txt    # Linux worker started with --workdir /workspace
cat ~/workspace/hello.txt   # macOS worker started with --workdir ~/workspace
```

**Pass condition:** the text describes the kernel of the new host, which shows that the tool calls executed there.

A worker that you wrote yourself for Claude Models on Google Cloud (Anthropic managed) leaves the file in its own working directory, so look there instead.